**I signed a Claude Enterprise member out everywhere and got their normal user object back, role and all. Did it actually work?**

A 200 with the `user` object is the success response. The Admin API's beta sign-out request doesn't change the member's role or other fields. The request has no body and takes only the member's `id`, which the member list endpoint returns. In the Python SDK, which adds the `anthropic-beta: admin-user-sign-out-2026-10-08` header for you:

```python
import anthropic

client = anthropic.Anthropic()

user = client.beta.organization.users.sign_out("user_01AbCdEfGhIjKlMnOpQrSt")
```

With a `write:members` key, the response looks like this:

```json
{
  "type": "user",
  "id": "user_01AbCdEfGhIjKlMnOpQrSt",
  "email": "jane@example.com",
  "name": "Jane Smith",
  "role": "user",
  "added_at": "2026-06-12T09:14:03Z"
}
```